While wrapping an HTTP call in her team's internal library, Adaeze needs to decide which headers to expose. The call blanks out one entry in an agent's memory history on Amazon Bedrock, and she wants to know what to send and whether any of it is mandatory.

The call is the beta Redact a Memory Version endpoint of the Claude API on Amazon Bedrock. Apart from AWS authentication, it accepts two headers, and both are optional. `anthropic-version` is a string. `anthropic-beta` is an array of AnthropicBeta values. Anthropic's example request sets them like this:

```
anthropic-version: 2026-10-21
anthropic-beta: managed-agents-2026-04-01
```

Adaeze can model the first as an optional string and the second as an optional list in her wrapper, and use these two values as the defaults to match the example request.